**Q: What kinds of error messages does an Anthropic telemetry destination report? Mine says `invalid address` and I'd hoped for more detail.**

A: On `anthropic_beta_telemetry_destination` in the Anthropic Terraform provider, `delivery_health.traces.last_error` describes the most recent failed delivery. Example messages are `temporary DNS failure`, `TLS failure`, `timeout`, `connection failure`, `invalid address`, `HTTP error (status 503)` and `redirect (status 301)`.

The `invalid address` message appears both for a hostname that doesn't exist and for an address that isn't publicly routable, so check for both causes. The message never contains the endpoint's response body, a header value, a network address or TLS details.